A community radio station condenses the day's wire stories into a bulletin script with a Claude model from before the 4.5 generation. On busy news days the job fails with a validation error before any text is written, although the stories themselves fit.

The cause is the sum: on models older than Claude 4.5, the Claude API rejects a request whose input tokens plus `max_tokens` exceed the context window. The station can opt in to the newer handling by sending this beta header:

```
model-context-window-exceeded-2025-08-26
```

With it, the request is accepted, and if generation reaches the window limit it ends with `stop_reason: "model_context_window_exceeded"`. The script code should check for that value before a bulletin goes on air. Claude 4.5 models and newer behave this way without the header. On any model, input that is too large by itself still returns a 400 "prompt is too long" error.